**Q: I assume the TRES report analyzer calls any repeated transaction hash in a Cost Basis Inventory export a duplicate. Right?**

Not quite. For the Cost Basis Inventory report (`COST_BASIS_INVENTORY`), the playbook of the `tres-report-analyzer` skill, part of the TRES Finance plugin for Claude Code, describes duplicate-looking entries by three conditions together: the same TX Hash, the same asset, and very close timestamps. A shared hash alone does not match that description.

Beyond duplicates, the playbook directs Claude to work through the `raw_data` tab and count total inventory entries, break them down by Is Taxable (taxable vs. non-taxable acquisitions) and by Is Internal Transfer, and total the quantity and cost across all inventory.